**Charting company fundamentals in S&P Global's earnings preview template**

The earnings-preview-beta skill belongs to S&P Global's partner-built plugin in the anthropics/financial-services repository. Its report template describes an HTML earnings preview for a single company, with charts drawn by Chart.js. The target length is 4-5 printed pages, with the appendix counted separately. Arial Narrow is the font for body, headings, tables and charts, and emojis are banned everywhere because the report is a professional research document.

Three charts cover the company's quarterly results. The Revenue & EPS chart combines bars and a line over 8 quarters: bars show quarterly revenue against the left y-axis, and the line shows diluted earnings per share (EPS) against the right y-axis. The margin trend chart draws two lines, gross margin % and operating margin %, on a y-axis that shows 1 decimal place.

The revenue growth chart is shorter than the Revenue & EPS chart. A year-over-year figure can be computed only when `financials.csv` holds both a quarter and the same quarter a year earlier, so 8 quarters of raw data typically produce 4 bars, not 8. Positive growth is green, negative growth is red, and there is no legend.

```js
createRevGrowthChart('chart-rev-growth',
  ['Q1 FY25','Q2 FY25','Q3 FY25','Q4 FY25'],
  [6.0, 4.8, 3.1, 2.7]
);
```

These measures follow fixed number formats. Revenue takes 1 decimal in billions ("$152.3B") and none in millions ("$4,521M"). EPS takes 2 decimals ("$1.47"), margins take 1 decimal with a % sign ("24.5%"), and growth rates take 1 decimal with a sign ("+5.2%", "-3.1%"). Market cap is written like "$562.1B", stock prices like "$172.35" and P/E ratios like "25.3x".